**Q: My Claude Managed Agents client fires off a custom tool the moment the agent asks for it, with no permission check. Is that okay?**

Only for tools on the `always_allow` permission. In Claude Managed Agents (beta), `always_allow` is the default for a custom tool that you create through the API, so a tool declared with `client.beta.agents.create` in Python and left at its default fits this pattern. Each call has a permission outcome, and a client that starts work as soon as the `agent.custom_tool_use` event arrives never looks at it. This handler is an example:

```python
case "agent.custom_tool_use" if event.name == "deploy":
    threading.Thread(target=deploy, args=(event.id, event.input)).start()
```

`deploy` stands for your own tool function. If the tool is on any permission other than `always_allow`, don't use a client written this way.